`/v1/organizations/analytics/apps/chat/projects` is the classic project usage endpoint of the Claude Enterprise Analytics API, and it reports only classic projects, which bundle chats. The new projects experience, where a project is one ongoing conversation in which Claude coordinates related work and starts a thread for each task, is reported at `/v1/organizations/analytics/projects`. No project ID appears on both, so complete coverage requires calling both. Classic figures exclude the new experience and can drop as users adopt it.